**`stop_reason` is an unreliable signal for paused compaction**

`stop_reason` takes the value `"refusal"`, not `"compaction"`, when the summary in a paused threshold compaction was blocked. Threshold compaction is the Claude API beta (`compact-2026-01-12`) that summarizes older context at a token threshold, and `pause_after_compaction` makes it pause after that step. Since the stop reason varies, Python code should search `response.content` for a block whose `type` is `"compaction"`.

```python
compaction_block = next(
    (block for block in response.content if block.type == "compaction"), None
)
```